The brand-review lead at a retailer writes the rules for advertiser submissions herself and revises them often. She doesn't code. Advertisers appeal rejections and want reasons, and one ad may be checked for several placements. She asks whether Anthropic's content policy enforcement cookbook, in the claude-cookbooks repository, suits her team.

In its pattern, Claude compiles a written policy into rules and extracts typed fields from each submission, and a plain-Python rule engine decides the verdict. The README says this fits when the policy is yours and changes often, when verdicts have to be explained to submitters or auditors, when the same content gets re-checked across placements or policy versions, and when the policy's owners aren't engineers.

Her case matches all four. The engine's trace shows which rules fired and why, and re-checking under a different placement or a new ruleset version costs nothing, according to the README.